A birdwatching app sends members' camera shots to the model for species suggestions. After an upgrade from Claude Opus 4.6 to Claude Opus 5.6, token use per photo jumps, although the developer turned nothing on.

High-resolution image support is automatic on Claude Opus 5.6. Relative to Claude Opus 4.6, 4.5 and 4.1, the limit on an image's long edge rises from 1,568 to 2,576 pixels, and the limit on visual tokens rises from 1,568 to 4,784. As a result, a full-resolution image can use about three times as many tokens.

The choice depends on the photo. A distant bird whose feather markings matter can be sent at full resolution to use the extra detail. For a close, clear shot where that detail isn't needed, the app should downsample the image before sending it.